Crossword constructors chat with a grid-building assistant for dozens of messages. The product owner wants at most eight consultations with the pricier model per puzzle, but setting `max_uses` to 8 did not hold the total down.

In Claude's advisor tool (Messages API beta, header `advisor-tool-2026-03-01`), an executor model consults an advisor model, and `max_uses` limits a single turn. There is no built-in conversation-level cap, so the application counts advisor calls itself and removes the tool from `tools` at eight. The API keeps the old `advisor_tool_result` blocks, which need no stripping, and the executor cannot call the advisor in that request.

Three cautions apply. No advisor call may be pending when the tool is removed. The advisor beta header must still be sent. If the history holds thinking blocks, the request can get a 400 error unless `thinking.block_binding.prefix_mismatch_behavior` is `"drop_block"` (beta header `thinking-binding-controls-2026-08-01`).